**Sharing a ready-made Claude setup with a team**

One person has assembled a useful Claude setup, with skills that describe how tasks get done and connectors that reach the team's tools and data. Now everyone on the team should have it. Those pieces can be bundled into a single package that is shared and used in chat, in Cowork, and in Claude Code. Such a package is called a plugin.